Sessions in Claude Managed Agents are stateful resources. A session's transcript persists until you delete it, so deletion is an action that you take. This behavior is part of the data handling terms for Managed Agents, which is in beta on the Claude API and Claude Platform on AWS and uses the beta header `managed-agents-2026-04-01`. Those terms cover the `/v1/sessions` endpoint, along with `/v1/agents` and `/v1/environments`.